# How to Run the Plan Mode Play in Claude Code

Anthropic's AI-native SDLC playbook (August 21, 2026) makes plan mode the default way to begin build work. In plan mode Claude reads the codebase but changes nothing. The playbook contrasts this with traditional practice, where an engineer's approach lives in their head, or at best a ticket comment, and a reviewer first sees the finished diff, when rework is slow.

**Before starting.** You need Claude Code with access to the repository, plus the intent artifact if one exists. A `CLAUDE.md` file helps. It holds what a new joiner would need (conventions, commands, architecture and the team's most frequent mistakes), and Claude reads it at the start of every session. The whole team maintains it and revises it when a mistake is made. Creating one has no prerequisites and takes only a repo, an installed Claude Code and one engineer who knows the code well.

**Steps.**

1. Open the session in plan mode.
2. Hand over `intent.md` (what was asked for) and the approved `spec.md` (the requirements and design). Request an implementation plan naming the files that change, the order of work and the tests that prove it. Let Claude interview you.
3. Question the plan: what could break, which step is riskiest, which alternatives Claude passed over.
4. Revise until an engineer who never saw the conversation could build the change from the plan alone.
5. Commit the approved version as `plan.md`. It enters the audit trail, and the PR review play in Stage 5 (Deploy) later compares the diff with it.
6. Accept the plan and let Claude implement. The playbook says a solid plan often means a single pass.
7. If the implementation diverges, update `plan.md` in the same commit. Consider a hook to keep the two synchronized.